Every time he starts working with his AI coding agent, a frontend developer pastes the same paragraph from a notes file: how the project builds, which command runs the tests, how components are named. He is tired of repeating it.

Claude Code has a command for this. Inside Claude Code, in the project, he runs it once:

```
/init
```

Claude reads the project and writes a file called `CLAUDE.md` that holds its build commands and conventions, so he can stop re-explaining the basics. The Claude Code communications kit's launch announcement makes `/init` the first thing to do after getting started, whether through the Code tab in Claude Desktop or by running `claude` in the repository from the terminal. After that he can go straight to a real request, such as asking what is risky in his working diff before he pushes.